Design a long-running tool so that a repeated call is safe if its MCP server is reached through an MCP tunnel in Claude Enterprise. The tunnel client's connections close as a matter of routine, at any hour, and whatever call is underway at that moment can fail. Resending is left to the member or to Claude. The longer a call runs, the greater its exposure to these interrupted calls.